**Comparing the string types in the Claude platform Workspaces API**

Several types in the Workspaces API on the Claude platform are strings drawn from a short list of named values. Four of them are compared here.

| Type | Documented values | Count |
|---|---|---|
| `WorkspaceRole` | `"workspace_admin"`, `"workspace_billing"`, `"workspace_developer"`, `"workspace_restricted_developer"`, `"workspace_user"` | 5 |
| `NoBillingWorkspaceRole` | `"workspace_admin"`, `"workspace_developer"`, `"workspace_restricted_developer"`, `"workspace_user"` | 4 |
| `AllowedInferenceGeo` | `"global"`, `"us"` | 2 |
| `WorkspacePolicyField` | `"external_key_id"` | 1 |

The two role types overlap almost entirely. Every value of `NoBillingWorkspaceRole` also belongs to `WorkspaceRole`, and the single difference is `"workspace_billing"`, which only the five-value type contains.

`AllowedInferenceGeo` is shorter: a value of that type is either `"global"` or `"us"`.

`WorkspacePolicyField` differs from the other three because its documentation carries a caveat. The type is used for the `field` member of `WorkspacePolicyViolationErrorDetails`, the details object for the error code `workspace_policy_violation`, where it names the request field that the broken rule applies to. Only `"external_key_id"` is listed, but the API reference says that other values may be returned. Code that reads `field` from a policy violation therefore cannot assume that `"external_key_id"` is the only string it will see.